**Is "External Storage" a bucket that Anthropic hosts for us?**

*I saw `BetaExternalStorage` in the Claude API and assumed it was extra space on Anthropic's side that we upload our own files into. Is that right?*

No, the ownership and the direction are both the other way around. In the Claude API's beta organization API, a `BetaExternalStorage` object represents a storage bucket in your organization's own cloud account. Anthropic is the one writing to it: it writes inference data into the bucket from each Workspace that the storage is attached to.

To view one of these objects, call Get External Storage, `GET /v1/organizations/external_storage/{external_storage_id}`, which returns a single External Storage in the organization.